`--permission-mode=dontAsk` and `--dangerously-skip-permissions` are Claude Code flags that avoid permission blocks during long-running tasks. The advice to use them is given specifically for sandboxed environments. As a general practice, the recommended alternative to skipping permissions entirely is `/permissions`, which pre-approves common safe commands and keeps an auditable allowlist. Sandboxing itself is off by default and may be disabled by your organization's policy.